**Can I rely on Claude Tag's path filter alone to keep an admin token away from other endpoints?**

*I set `/v1/data` and left the token's full permissions in place.*

Limit the token at the service as well, because path prefixes don't replace the service's own permissions. Also look at how matching works in the Claude Tag API (beta, Claude Enterprise organizations only). A credential's `path_prefixes` entries are text prefixes, so `/v1/data` matches anything beginning with those characters, `/v1/data-2` included. Writing `/v1/data/` narrows it to paths underneath, but then `/v1/data` itself no longer matches. An empty list matches every path, and sending JSON `null` stores an empty list, so `null` opens the credential to all paths on its hosts.